Once a Claude Managed Agents workflow run (beta) ends, the agent that the session runs gets a turn. A workflow run is the background execution of a program that this agent wrote to run many agents. The agent uses the turn to read what the run did, and afterward it can answer you or start another run. In some cases the turn comes later, and in some it doesn't come.